A home-renovation chatbot on Claude Opus 5 chats lightly about paint colors until a user asks how to sequence a whole kitchen rebuild. To get deeper work on that question, the developer has been starting a fresh conversation with different settings, which throws away the cached history.

Per-message effort removes the need for that. It entered beta on September 1, 2026 on the Claude API for Claude Fable 5.1, Claude Mythos 5.1, and Claude Opus 5, and made it possible to change effort for later turns while preserving the prompt cache.

It takes two steps:

1. Inside `messages`, add a `role: "system"` message that carries `output_config.effort`, placed where the new level should begin.
2. Include the `mid-conversation-output-config-2026-07-01` beta header in the requests.

Turns after that message use the new effort, and the cached paint discussion stays usable.